To act on a ranked lead, an owner needs to see who it is, how it scored, what it last did and what to try next. An entry covering those points lists name, company and numeric score; the most recent activity by age in days and by type (email reply, site visit or email open, for instance); brief context such as ideal customer profile (ICP) fit or lead age; and a suggested next step. That is the entry format in the happy-path example of lead-triage, a skill in Anthropic's Small Business plugin.